A game studio uses Claude Opus 5.6 through the Message Batches API to draft lengthy quest scripts, and wants any script that stops partway to be picked up later. Resumable Messages (beta) does this in batches, and it needs two switches.

The first is on the batch: send the `resumption-2026-10-08` beta header every time a batch is created, including follow-up batches. With the SDK, call the beta batch methods. The second is on the request: add `resumption` to the `params` of every request that might need continuing. The relevant fields inside `params` look like this:

```json
{
  "model": "claude-opus-5-6",
  "max_tokens": 32768,
  "resumption": { "type": "enabled" }
}
```

Because the setting lives in each request's `params`, the studio can enable it for the long scripts and omit it for short item descriptions it never plans to continue.